**The Stytch Plugin for Claude: An Overview**

The Claude marketplace lists a plugin named Stytch, which carries the tagline "Manage your Stytch Project." The plugin provides the Stytch MCP Server. According to its listing, this server enables AI assistants to programmatically manage a Stytch Project, with Redirect URLs and Email Templates named as examples of what can be managed, along with more.

The server exposes its capabilities as tools, meaning named operations that an assistant can call. At the level of the project itself there are two such tools. One, `createProject`, creates a project, and the other, `listProjects`, lists projects.

Redirect URLs, the first example that the listing names, have four tools of their own. A new one is added with `createRedirectURL`, the existing ones are retrieved with `getAllRedirectURLs`, one is changed with `updateRedirectURL`, and one is removed with `deleteRedirectURL`.

Email Templates, the second named example, follow the same four-part pattern. The tools are `createEmailTemplate`, `getAllEmailTemplates`, `updateEmailTemplate` and `deleteEmailTemplate`. Both of the resources highlighted in the Stytch listing can therefore be created, retrieved, updated and deleted through the Stytch MCP Server.